`httpx2.alias_httpx()` belongs at the very top of an application's entry point when that application runs on `anthropic` Python SDK 1.x, whose HTTP layer is the `httpx2` fork of `httpx`. The file opens with `import httpx2`, the alias call comes next, and any later `import httpx` in the process returns the `httpx2` module.

```python
# the very first lines of the application's entry point
import httpx2

httpx2.alias_httpx()

import httpx  # now the httpx2 module: httpx.Client is httpx2.Client
```